**Q: I'm planning IdP groups for both Claude and Console. Are the roles the same everywhere?**

They differ by product and plan, so plan your Identity Provider (IdP) groups separately. The Claude Team plan has three roles: Owner, Admin and User. Claude Enterprise plans, both seat-based and usage-based, have those three plus Custom. A member with the Custom role has no default permissions and gets access only from the custom roles assigned to their groups in Claude.

Claude Console has its own set of six roles: Admin, Developer, Limited Developer, Billing, Claude Code User and User. When you map groups to roles for Just-in-time (JIT) or SCIM provisioning, create one IdP group for each role you intend to assign.